# Design note: redirect URIs for a Claude Platform OAuth app

**Context.** Our app uses Claude Platform OAuth, currently in beta. After a person approves a request, `auth.claude.com` sends the browser to our `redirect_uri` with an authorization code. We need callbacks for production, staging, and developer machines.

**Constraints.**

- Matching is exact. A registered `https://app.example.com/callback` does not cover longer paths or other hosts, because prefixes and wildcards are not supported.
- An app may register at most 10 URIs.
- HTTPS is mandatory and fragments are forbidden. Plain HTTP is allowed only for local-development URIs on `localhost`, `127.0.0.1`, or `[::1]`.
- One pattern exists: a local-development URI registered with an asterisk in the port position matches every port.

**Decision.** We register three entries:

```text
https://app.example.com/callback
https://staging.example.com/callback
http://localhost:*/callback
```

The third lets developers run on whichever port they like while using one slot of the 10.

**Consequence for the code exchange.** The request to `https://auth.claude.com/v1/oauth/token` must repeat the `redirect_uri` from the authorization request. We save the value with each pending authorization, so a flow begun on `http://localhost:3000/callback` finishes with that string. It is sent with `grant_type` set to `authorization_code`, the callback's `code`, the PKCE `code_verifier`, and the client authentication trio of `client_id`, `client_assertion_type`, and `client_assertion`.

**Consequence for error handling.** Errors reach our callback only when the `redirect_uri` matches a registered URI. For an unregistered value, `auth.claude.com` does not redirect the browser at all. Our callback handler will never see that mistake, so a new environment needs its URI registered before anyone tests the flow there.